Rania leads a backend team, and several developers change models in the middle of long sessions. She wants some of those changes stopped, some confirmed first, and some labelled with a note.

Claude Code, Anthropic's agentic coding tool, added two hook events for this in version 2.1.251: `PreModelSwitch` and `PostModelSwitch`. A hook event is a named moment in a session that a hook can respond to. With these two events, hooks can block, confirm, or annotate a model switch, which matches Rania's three cases.

The same version gave more information to `SessionStart` resume hooks, the hooks that fire when a session is resumed. They began receiving the session's staleness and the estimated re-cache cost. If Rania's team also writes a hook for resumed sessions, it has both values available from 2.1.251 on.